With 1000+ employees and many teams and initiatives under way, a company's newsletter works better when similar items are grouped together. Claude might cluster bullets as {product development, go to market, finance}, as {recruiting, execution, vision}, or as {external news, internal news}, while trying to give each area of the company good coverage. The company size and the grouping advice are both stated in company-newsletter.md, part of the internal-comms skill in Anthropic's anthropics/skills GitHub repository.